Plain text can reach the Claude API citations feature by two routes: through a Files API upload referenced by `file_id`, or written straight into the request. For text an application already holds in memory, the second route uses a `document` block whose source type is `text`, with citations switched on:

```json
{
  "type": "document",
  "source": {
    "type": "text",
    "media_type": "text/plain",
    "data": "The library opens at nine. It closes at six."
  },
  "title": "Opening Hours",
  "context": "Posted at the front desk",
  "citations": { "enabled": true }
}
```

Only the string in `data` can be cited here, not `title` or `context`.